**Q: Honestly, it bugs me that MCP primitives just come as one long flat list. Surely somebody has thought about organizing them better?**

The Progressive Disclosure working group of the Model Context Protocol (MCP) is looking at that question. Its focus is exploring how MCP primitives might be organized beyond flat lists. Note the wording: the group's task is an exploration of possible ways to organize primitives. Tapan Chugh and Sam Morrow lead the working group, and its Discord channel is `#progressive-disclosure-wg`. As with each MCP working group, a charter sets its scope, its leads, and how it operates.